**Knowing whether a refused reply can be continued**

Amara's retry code for a homework-help service guesses whether to continue a declined answer by checking if any text came back. The guess is sometimes wrong.

A beta Messages API refusal states it outright. `stop_details.fallback_has_prefill_claim` is set only when `fallback_credit_token` is present, the code that refunds the cache-miss cost of retrying on the fallback model. When the flag is `true`, Amara resends the same request body plus one appended `assistant` message and attaches the token. That message holds the response's `content` with two adjustments: trailing whitespace is stripped from the final text block, and unpaired `tool_use` blocks are omitted.

The flag is advisory. If the appended-assistant retry is rejected with a 400 despite `true`, she falls back to resending the original request body with the token. The token expires 5 minutes after the refusal.